Sam has moved from sales into product work and has never analyzed interviews. With fifteen transcripts open, he is tempted to start labelling the first one immediately and wonders what order experienced researchers follow.

The synthesize-research skill, in the product-management plugin of Anthropic's anthropics/knowledge-work-plugins repository, describes thematic analysis as the core method for synthesizing qualitative research. It has six steps:

1. Familiarization
2. Initial coding
3. Theme development
4. Theme review
5. Theme refinement
6. Report

Coding here means tagging observations, quotes and data points with descriptive labels. Sam's impulse skips the first step. Familiarization means reading through all the data to get a feel for the overall landscape before coding anything, so all fifteen transcripts are read before the first tag is applied.